A property-management company has its own procedure for triaging tenant repair requests. Anthropic's ready-made document helpers for PowerPoint, Excel, Word, and PDF do not cover it, and the developer wants the agent to follow the in-house version.

Custom skills in Claude Managed Agents handle this case. Skills are reusable, filesystem-based resources that supply domain expertise, and a custom skill is one created in your organization via the Skills API. An agent references it by `skill_id` plus an optional `version`.

In the Python SDK (agent creation uses the `managed-agents-2026-04-01` beta):

```python
agent = client.beta.agents.create(
    name="Repair Triage Agent",
    model="claude-opus-5-6",
    system="You triage tenant repair requests.",
    skills=[
        {"type": "custom", "skill_id": "skill_abc123", "version": "latest"},
    ],
)
```

The `skill_id` is the ID from the Skills API. `version` takes `"latest"` or a specific version number, and it defaults to `"latest"` when omitted.